**Q: In practical terms, what does my Claude API app gain from a remote MCP server?**

It gains remote access to services and tools. A remote MCP server is one that a company has deployed and that makes its services and tools reachable through the MCP protocol. When you connect such a server to the Claude API with the Anthropic MCP connector API, the range of capabilities grows for two groups: you as the developer, and the end users of your product. Which services and tools you get depends on the particular server, so its documentation is the place to look. Third-party servers are not run or endorsed by Anthropic, so connect only to those you trust.